During an incident review, a support engineer opens the tracing dashboard expecting to read what a tool returned. He wonders whether the exported records were ever configured to carry that text at all.

The setting to check is `items.traces.content_mode` in the `anthropic_telemetry_destinations` data source of the Anthropic Terraform provider. This read-only String describes what the exported spans contain, where a span is one of the records delivered to the destination as part of a trace. It has exactly two available values, "metadata_only" and "content".

He finds the item whose `id` (`tdst_...`) matches the destination feeding his dashboard and reads its `traces.content_mode`. Content, in this data source, means model prompts and responses, and tool inputs and outputs, so the value tells him which mode that destination uses.